**Building a multiagent setup is a lot more engineering than routing easy tickets to a lower effort level. Does the data justify the extra architecture for coding?**

Anthropic's 134-task coding benchmark on Claude Managed Agents showed no clear gain from it. Sending a share of tasks to Claude Opus 5.5 at `low` effort and the rest to `medium` gives a straight line between those two results, which is a calculation and not a run. At their own cost, Claude Opus 5.5 with Claude Haiku 5.5 subagents passed 0.5 percentage points more than that line with a delegation prompt (interval 2.3 fewer to 3.2 more) and 1.1 more without one (1.2 fewer to 3.3 more). Both intervals span zero, so the subagent setups sat neither above nor below the line.